# Troubleshooting: A Platform Client Class Will Not Resolve (Anthropic C# SDK)

**What you see.** The file has `using Anthropic;` at the top and `AnthropicClient` resolves, but the class for reaching Claude through Bedrock, Vertex, Foundry or AWS is not found.

**Cause 1: the class is outside the `Anthropic` namespace.** That namespace supplies `AnthropicClient` and the top-level options. Platform clients are not part of it. Each one has a namespace of its own and ships as a separate NuGet package, so the project needs both the extra package and the extra `using` line.

**Cause 2: the class name was guessed.** Three of the four names follow the pattern of the namespace, and the Bedrock one does not: it contains the word `Mantle`.

```csharp
using Anthropic;          // AnthropicClient, top-level options
using Anthropic.Bedrock;  // AnthropicBedrockMantleClient
using Anthropic.Vertex;   // AnthropicVertexClient
using Anthropic.Foundry;  // AnthropicFoundryClient
using Anthropic.Aws;      // AnthropicAwsClient
```

**Cause 3: Bedrock and Aws were treated as one.** `AnthropicAwsClient` in `Anthropic.Aws` is a different client from `AnthropicBedrockMantleClient` in `Anthropic.Bedrock`, and the two come in different packages. Importing `Anthropic.Aws` does not bring the Bedrock class into scope.

**Checks, in order.**

1. Compare the class name character by character with the list above.
2. Confirm that the NuGet package for that platform is referenced by the project. Installing the Vertex package gives you `AnthropicVertexClient`; `AnthropicFoundryClient` needs the Foundry package as well.
3. Add the `using` directive for the platform's namespace. `using Anthropic;` by itself is enough for `AnthropicClient` but not for any of the four platform clients.